**Q: So registry-browser will scour the web, tell me which legal skill is best, and install it for me? That's how I'd been picturing it.**

None of the three, actually. The registry-browser skill in Anthropic's Legal Builder Hub plugin (anthropics/claude-for-legal) sets out what it leaves alone. It installs nothing: it browses, and a separate skill, skill-installer, does the installing. It doesn't rate or review skills either; it shows you the SKILL.md file and you judge for yourself. Its search also stops short of the whole internet, covering only the watched registries, the skill collections on your watchlist.